Reasoning and code stay in separate tags when the generator answers in the Claude Cookbook evaluator-optimizer example (December 2024). The model's understanding of the task and feedback, along with its plan to improve, belongs in `<thoughts>`, while the implementation belongs in `<response>`. The same instructions point the model at the task in `<user input>` and ask it to reflect on any feedback from earlier rounds. They are stored in the Python string `generator_prompt`, which begins:

```text
Your goal is to complete the task based on <user input>. If there are feedback
from your previous generations, you should reflect on them to improve your solution
```